**Q: Our MCP server builds a skill's content on the fly, so I have no fixed files to hash. Should I leave `resources` out of the listing entry?**

Don't omit it, because an entry with no `resources` field at all is invalid. Under SEP-2640, the MCP Skills Extension proposal created on 2026-04-23, `resources` normally holds an array of the skill's files with digests and sizes. A skill whose content is generated dynamically carries the string `"dynamic"` in place of that array in its `skills/list` entry. An illustrative entry:

```json
{
  "uri": "skill://daily-report/SKILL.md",
  "frontmatter": {
    "name": "daily-report",
    "description": "Assemble the team's daily report"
  },
  "resources": "dynamic"
}
```

The `uri` and `frontmatter` fields remain required. SEP-2640 is Final and preserved as a historical record, so check the current MCP specification for later changes.